`inferenceGatewayBaseUrl` is an example of a provider's base URL setting in third-party (3P) deployments of Claude Desktop, and it should hold the final address when the gateway redirects. Claude Desktop v20.24353.0 (2027-01-05) began showing an error if a gateway redirects model requests to another host, to another port, or from `http` to `https`. Administrators whose gateway does this were told to correct the base URL before updating.